A safety audit process "100 times faster than a human" was the stated need behind one energy company's selection of Claude on Google Cloud. Performance counted as a critical factor in that decision, according to Anthropic's case study. The data scientist who stated the need also said of the company's experience that "Claude is accurate and quick." He is Dr. Marwan Sherri of AES.